A solo advisor notices that the mix he is considering for a client came out ahead of the client's current holdings in his review document. He is tempted to tell the client that the new mix will do better.

The document does not support that statement. In Anthropic's Claude for Financial Advisors plugin, the portfolio-rebalance-review skill's drift-analysis template describes its current-against-proposed performance comparison this way: "This is how the proposed allocation would have behaved over a period that has already happened, not a claim about how it will behave."

The comparison looks backward. It covers only the periods for which both the current and the proposed portfolio have history, and it is included only when the advisor asked for it and the proposed portfolio was saved. In this plugin Claude gathers, compares and presents information, while the advisor exercises judgment and makes the recommendation.